**Code review question: a teammate calls the cleanup function on the line after the async tool loop returns. Good enough?**

No, because an exception from the loop skips that line. The Python async tool loop tutorial for the Claude Messages API (it uses `claude-opus-5-6`) puts the cleanup in `finally`:

```python
try:
    run_loop()
finally:
    end_running_calls()
```

`run_loop()` sends the requests and answers Claude's tool calls. `end_running_calls()` records final results that were never sent, stops the background work, and closes each running call with a `failed` result in `messages`. With this structure, the calls are ended however the loop stops: a normal finish, a failed request, or an error raised while the loop is waiting on a call.